Comparing the length of two streamed replies in tokens calls for each reply's final output count. With the Claude API in the Anthropic Ruby SDK, that figure is taken from the accumulated message, the full message that a stream provides once it has ended. The expression is `stream.accumulated_message.usage.output_tokens`, and it waits for the end of the stream before producing a number.

```ruby
["Write a haiku", "Write a sonnet"].each do |prompt|
  stream = client.messages.stream(
    model: :"claude-opus-5-6",
    max_tokens: 64000,
    messages: [{ role: "user", content: prompt }]
  )
  puts stream.accumulated_message.usage.output_tokens
end
```